# Worked Example: A Berlin Weather Check with Strict Thinking-Block Binding

This example uses the Python SDK and Claude Sonnet 5.5. A cyclist asks whether to leave extra time for a meeting, Claude calls a `weather` tool, and the program needs a thinking block (the block containing Claude's reasoning) to replay afterward.

```python
import anthropic

client = anthropic.Anthropic()

tools = [{
    "name": "weather",
    "description": "Get current weather information for a location.",
    "input_schema": {
        "type": "object",
        "properties": {"location": {"type": "string"}},
        "required": ["location"],
    },
}]
question = "I'm about to cycle across Berlin to a meeting. Use the tool, then tell me whether to leave extra time."
messages = [{"role": "user", "content": question}]

for _ in range(3):
    response = client.beta.messages.create(
        model="claude-sonnet-5-5",
        max_tokens=16000,
        thinking={"type": "adaptive", "display": "summarized",
                  "block_binding": {"prefix_mismatch_behavior": "error"}},
        output_config={"effort": "xhigh"},
        tools=tools,
        betas=["thinking-binding-controls-2026-08-01"],
        messages=messages,
    )
    thinking_blocks = [b for b in response.content if b.type == "thinking"]
    tool_use_blocks = [b for b in response.content if b.type == "tool_use"]
    if thinking_blocks and tool_use_blocks:
        break
```

**The beta call.** Pairing the beta header with `block_binding` gives strict prefix binding that works identically on every account. The prefix is the system prompt, the `tools` array and the earlier messages. With `"error"`, the Claude API refuses a later request that replays a thinking block after that prefix has been altered.

**The loop.** Thinking on Claude Sonnet 5.5 is adaptive, and now and then the model skips it, even at `"xhigh"` effort on a tool-use request. The loop therefore checks for a block and tries up to three times. All three attempts may come back without one, so the code that follows should test both lists again.

**The next request.** After running `weather`, append `{"role": "assistant", "content": response.content}` and then a user turn with the `tool_result`. Reusing `response.content` keeps the `thinking`, `redacted_thinking`, `text` and `tool_use` blocks unchanged and in their original sequence, which the follow-up requires.